**FAQ for Claude Enterprise Owners responsible for an MCP tunnel**

*Where is my tunnel's page?*
In claude.ai, under **Organization settings > Tunnels**, at https://claude.ai/admin-settings/tunnels. An Owner or Primary Owner opens it.

*How can I tell whether the tunnel is from the research preview?*
Any one of three signs on its page identifies it: a **Beta** badge, **Beta token**, or the absence of a **Connect tokens** section.

*Does that change how we troubleshoot?*
It depends on the release. On 3.0.0 or later, a research preview tunnel uses the regular Claude Enterprise troubleshooting instructions. On an earlier release those instructions don't apply, so upgrade from the research preview or contact your Anthropic account team.

*The page shows **Needs certificate**. Will connectors work in the meantime?*
No. Claude sends the tunnel no requests for as long as that label shows.

*Our Helm install failed with a hook error, and an engineer wants to delete the namespace and start over. Is that safe?*
It isn't. The `mcp-tunnel` Secret can hold a certificate authority (CA) that is already on the tunnel, so neither the Secret nor its namespace should be deleted. The engineer should read the setup Job's error instead:

```bash
kubectl -n mcp-tunnel logs job/mcp-tunnel-setup
```

After matching the message to a setup error and correcting it, the engineer runs setup again, and that procedure says when `helm uninstall` is appropriate. If the Job's pod never started, the thing to correct is whatever `kubectl -n mcp-tunnel describe pod <pod>` names. An install with a different name uses that name in place of `mcp-tunnel`.